The Design plugin for Claude supports accessibility audits, according to its listing in the Claude Marketplace. Its example prompt for this use reads "Audit this page design for WCAG 2.1 AA compliance issues". The example points the audit at a page design and names WCAG 2.1 AA as the standard to check against.